**If I connect Granola to Claude, doesn't Claude get to read all of my coworkers' meeting notes too?**

No, not unless you can already open those notes yourself. The Granola listing in the Claude Marketplace states the limit directly: "Claude only sees notes you can already access in Granola." Your own Granola access sets the boundary for the plugin. A colleague's note that you cannot reach in Granola is also out of Claude's reach through the plugin. A second limit comes from your plan, because transcripts and full meeting history need a Granola Business or Enterprise plan.